**One Google Cloud offering for API calls, agents, coding and administration**

An organization may want direct API calls, managed agents, Claude Code and administrative controls all reached through its Google Cloud project. The Messages API and the Models API cover the direct calls, and Claude Managed Agents covers the agents. Claude Code can be pointed at the same project. For administration and compliance there are workspaces, user profiles, reporting and compliance APIs, encryption keys and options for data handling. The offering that provides this range is Claude Models on Google Cloud (Anthropic managed), operated by Anthropic.